**Claude seems to struggle with the tiny labels in my app when I use computer use from Claude Code. Am I supposed to resize the screenshots myself?**

You don't need to handle the screenshots. In the Claude Code CLI on macOS, computer use lets Claude see your screen through screenshots, and Claude Code automatically downscales large ones before they go to the model.

That reduction can leave small text or controls too small for Claude to read. The remedy is in the app Claude is working with: increase the size of its text or controls there, so they remain legible once the screenshot has been scaled down.